**Q: I've set up plenty of CI pipelines. In a Claude Code plugin eval, how do I assert that the test suite went green during the run?**

`claude plugin eval` has no custom-code graders, so you capture the outcome inside the run and check it afterward. It takes three pieces. First, have the case's prompt ask Claude to run the build or test and write the outcome to a file. Second, add a grader (a pass/fail check) on that file. Third, add a `tool_used` grader whose `input_match` names the command, which asserts that the command ran. The file grader tells you what outcome was recorded, and the `tool_used` grader tells you Claude executed the command. The tools a case may use are listed in `allowed_tools` in its `prompt.md` frontmatter, so grant the ones this task needs.